Retiring a plugin from a Claude Enterprise organization's library marketplace starts with its skills being withdrawn from claude.ai. That withdrawal cannot happen without the customer-managed encryption key, in organizations that have one, so a removal attempted during a key outage can fail and leave the plugin undeleted. The Plugins API request involved is:

```
DELETE /v1/organizations/plugins/{plugin_id}
```

The response that signals this outcome is `400 cmek_key_disabled`, and it clears after the key is restored.